**I've deployed Claude Desktop by MDM for a while and now need Vertex Workforce Identity. What are the keys, and what do they map to in JSON?**

Claude Desktop v1.10628.0 (2026-06-02) added three MDM keys for it. `inferenceVertexWorkforceAudience` (string) is the audience, `inferenceVertexWorkforceUserProject` (string) is the billing project, and `inferenceVertexWorkforceOidc` (object) describes the OIDC identity provider. In JSON for local-file or bootstrap remote configuration, they become `audience`, `userProject` and `oidc` under `inference.credential`. Within `oidc`, `redirectPort` is an integer and the other fields shown are strings:

```json
{
  "inference": {
    "credential": {
      "audience": "<string>",
      "userProject": "<string>",
      "oidc": {
        "issuer": "<string>",
        "authorizationUrl": "<string>",
        "tokenUrl": "<string>",
        "clientId": "<string>",
        "scopes": "<string>",
        "redirectPort": "<integer>"
      }
    }
  }
}
```

Later, v1.17377.1 (2026-06-30) added the boolean subfield `omitOfflineAccess`, which omits `offline_access` from the OIDC scope request.